**Q: We turned on `--push-outcome-on-release` across our Claude Code self-hosted fleet. We clone with a custom `checkout` hook. Is everything preserved on resume now?**

Not in your setup. The flag makes a best-effort push of a session's outcome branches before release, but repositories checked out through a `checkout` lifecycle hook aren't pushed. Snapshot those repositories yourself from the `post-session` hook. Uncommitted changes are a second gap: they're lost on resume even with the flag set, because the fresh runner clones the repository again, so prompt sessions to push their work. The flag's push also can't be counted on when someone archives or deletes a session, or releases its runner from the session's menu. Self-hosted environments are in public beta on Team and Enterprise plans.